**Code review question: my pagination loop updates the saved cursor after every Compliance API response, success or failure. A teammate flagged the 429 path. Are they right?**

Your teammate is right. A 429 means the request returned no data, so the pagination cursor, your marker for where to resume, is still correct as of the last successful page. Do not advance it.

Update the saved cursor only after a page arrives successfully. On a 429, wait the number of seconds in the `retry-after` header, then resend the request with the same cursor. If that header is absent, for example because an intermediary stripped it, back off exponentially from 1 second, doubling up to 60 seconds, with the cursor unchanged.